The prefix check is a test that the Messages API runs when a thinking block is sent back to Claude Sonnet 5.6. It confirms that nothing ahead of the block has changed, which covers the system prompt, the tools and every earlier message. A request that fails the check returns, by default, a 400 error saying that the block is "bound to a different conversation".